# Worked Example: Limiting a Build-Fixing Agent in Claude Managed Agents

A team wants an agent that repairs broken builds. Anthropic names this job, along with testing releases, triaging alerts, and working through bug backlogs, as the kind of critical work that agents have taken on. These agents run unattended with access to internal systems, which Anthropic says led some teams to want the whole service, not just the sandbox, in their own environment. Before self-hosted Claude Managed Agents arrived in private beta in November 2026, such a team had to build that platform itself.

Nobody can be relied on to check each of this agent's steps, and Anthropic argues that the limits therefore belong in the architecture. The team applies them as follows.

**Execution.** The harness (the "brain") calls Claude, and the agent's code runs separately in the sandbox (the "hands"). The agent loop, session history, and vault secrets stay outside the sandbox.

**Credentials.** Vaults are designed to keep credentials out of the sandbox. On MCP tools and supported API calls, a proxy outside the sandbox attaches the credential to the request. Because this team self-hosts the service, it can also keep credentials in its own secrets manager.

**Network.** An environment can be restricted to a list of allowed hosts, and a request to any other host is blocked. For this agent the list might hold only the git host and the package registry. Since the team hosts the sandbox, it sets those limits in its own firewall.

**Review.** Managed Agents records every step the agent took, including each tool call and what came back. The team exports the record over OpenTelemetry to its existing monitoring tools and reviews the agent's activity next to its other systems.